Measured billing overlap between adjacent Claude tiers rests on one program's data. There the top tier at low effort was run twice and compared with the mid tier at medium effort, which was run once. One draw cost about 0.8× the mid-tier figure, the other about 1.5×, and the top tier solved more cases in both. These numbers establish a hazard without recording an actual miss: the mid tier's cell also failed the quality floor in that program, so a search sweeping up from the bottom would have escalated anyway.